**Must every request to the `claude-api` skill start with a slash command? Some sample prompts would help.**

Plain requests work too. In Claude Code, which bundles this Agent Skill, asking for help building with the Claude API activates it automatically:

```text
Build a streaming chat UI with the Claude API in TypeScript
```

A subcommand suits a job such as moving an existing project to a newer model:

```text
/claude-api migrate this code base to the latest Claude Opus model and re-tune effort
```

Running `/claude-api managed-agents-onboard` to set up an agent in Claude Managed Agents (beta) is a third typical task. Each time, the skill loads the relevant documentation for your language and guides Claude through the implementation with current API patterns and best practices.